**In my Claude Managed Agents deployment file I put `initial_events` in the frontmatter and also wrote instructions in the body. More context is better, right?**

No, pick one. In `deployments/<name>.md`, the file that `ant apply` uses to create a scheduled deployment, the Markdown body becomes a `user.message` kickoff, the event that starts each run. For an Outcome kickoff, `initial_events` goes in the frontmatter and the body stays empty. Never use both.

The frontmatter otherwise holds `schedule`, `async_tools` and the rest of the create body. The file names the agent and the environment by path. A reused environment is the exception: it has no file of its own, so put its existing `env_...` ID in `environment_id`.